**`org_entra_tenant_unlinked` event (Claude Enterprise audit logs)**

In the audit logs of a Claude Enterprise organization, `org_entra_tenant_unlinked` means that a Microsoft Entra tenant was disconnected from the organization. Its event info carries a single field, `entra_tenant_id`, which is the ID of the Microsoft Entra tenant. The field appears in `event_info`, the log column for details specific to each event type. Audit logs are an Enterprise-only feature, exported by Organization Owners and Primary Owners.